**Q: Writing an on-call runbook. For the Claude API errors that a retry won't fix, where should the responder look first? I mean 402, 403, 404 and 413.**

Each code points to a different place. For 402 `billing_error`, look for a billing or payment problem. For 403 `permission_error`, the operation is not allowed for the credential in use. For 404 `not_found_error`, check whether the endpoint is unknown, or whether the model is not found or not available to your organization. That last case surprises people, since an unavailable model sounds like a permissions matter but normally shows up as 404. For 413 `request_too_large`, the request exceeds size limits. All four are non-retryable, so the runbook step is to fix the cause before resending.